**Hiding 1M variants from the model picker**

On a plan that offers the 1M-token extended context window only through usage credits, selecting a `[1m]` model in Claude Code can trigger `Usage credits required for 1M context`. If you don't want those variants listed at all, Claude Code can drop them from the model picker completely. The setting that does this is the environment variable `CLAUDE_CODE_DISABLE_1M_CONTEXT=1`.